**Q: Two things bug me about my Claude Fable 5 agent: it's wordy, and I want control over when it stops for approval. How much prompt do I need to write?**

Much less than an exhaustive rulebook. Instruction following on Claude Fable 5 has improved enough that a brief instruction steers most behaviors, without naming each one. Both of your concerns fall under that. For verbosity, a short brevity instruction is as effective as listing every wordy pattern. For checkpoints, the moments in a long-running workflow when the agent pauses for you, there is no need to enumerate every case: state that it should pause only when the work genuinely requires you, such as before a destructive action. Plan on one short instruction per concern.